**Q: Can I just write `target/mcp-weather-stdio-server-0.0.1-SNAPSHOT.jar` in the Claude for Desktop config? I'm on Windows, if that changes anything.**

No. The path to the server JAR in `claude_desktop_config.json` has to be absolute, so a relative path starting at `target` is not the right form. Windows does change one thing: each backslash in the path is doubled inside the JSON.

For the Spring AI Java weather server, a Model Context Protocol (MCP) server, the Windows entry is:

```json
{
  "mcpServers": {
    "spring-ai-mcp-weather": {
      "command": "java",
      "args": [
        "-Dspring.ai.mcp.server.stdio=true",
        "-jar",
        "C:\\ABSOLUTE\\PATH\\TO\\PARENT\\FOLDER\\mcp-weather-stdio-server-0.0.1-SNAPSHOT.jar"
      ]
    }
  }
}
```

On Windows the file lives at `$env:AppData\Claude\claude_desktop_config.json`. After saving it, restart Claude for Desktop.